**Resource files in the Linear × Claude Managed Agents quickstart**

A resource file is how the Linear × Claude Managed Agents quickstart defines anything new: `memory_stores/<name>.yaml` for a memory store, `vaults/<name>.yaml` for a vault, or another `agents/<name>.md` for an additional agent. The `ant` CLI creates the resource and records it in `claude-lock.json` when the command below is run, naming whichever of these directories exist. Its ID is then read in `src/resources.ts` the same way the agent's ID is read.

```bash
ant apply --yes agents environments memory_stores vaults
```